Two architects are debating a floor plan in a thread where Claude helped earlier. Nadia wants Claude to stay out of this discussion, but the studio still relies on it elsewhere in the channel, including its routine posts.

Claude Tag's mute command fits because it works per thread by design. Inside a thread Claude is part of, Nadia sends:

```text
@Claude !mute
```

Claude stops replying in that thread. Other threads, the channel's top level, routine posts, and service notices are unaffected.

Muting or unmuting a thread requires the same access as messaging Claude there. The command must stand alone, with no added words. The mute ends when someone sends `@Claude !unmute` in the thread or @-mentions Claude there with a request.